**Does the Anthropic Rust SDK retry failed requests?**

*I was about to wrap every Claude API call in my own retry helper, since I assumed the Rust client makes one attempt and gives up. Is that how it works?*

It already retries. Out of the box, the Anthropic Rust SDK (beta) repeats a request up to two times for certain errors, which makes three attempts in total. The failures it retries are:

- connection errors
- timeouts
- 408 Request Timeout
- 409 Conflict
- 429 Too Many Requests
- 5xx server errors

One exception is worth knowing: some create methods, such as `client.messages().batches().create()`, are retried only after a 429 or a failure to connect, to avoid duplicate resources. If two retries is the wrong number for your application, change it or turn retries off with `max_retries()`.